Suppose GitHub Actions runs on the `main` branch of `your-org/your-repo` should get Claude API access through a service account, with the `workspace:developer` scope and a token lifetime of 600 seconds. Workload Identity Federation expresses this with the values below, entered in the Claude Console wizard or sent to the Admin API:

```json
{
  "name": "gha-main",
  "issuer_id": "fdis_...",
  "match": {
    "subject_prefix": "repo:your-org/your-repo:ref:refs/heads/main",
    "audience": "https://api.anthropic.com",
    "claims": {"repository_owner": "your-org"}
  },
  "target": {"type": "service_account", "service_account_id": "svac_..."},
  "workspace_id": "wrkspc_...",
  "oauth_scope": "workspace:developer",
  "token_lifetime_seconds": 600
}
```

This object is a federation rule, here named `gha-main`.